**Industry landscape reports and the `sector-overview` skill**

Market sizing, competitive dynamics and investment implications are the three topics of the industry landscape report that Anthropic's equity-research plugin can ask Claude to create. The first step in that instruction is loading the `sector-overview` skill, one of the skills used by the financial-services vertical plugins. The instruction comes from the sector slash command, defined in `commands/sector.md` of the equity-research plugin in the GitHub repository anthropics/financial-services:

```
Load the `sector-overview` skill and create an industry landscape report covering market sizing, competitive dynamics, and investment implications.
```

According to Anthropic's README for the repository, outputs are staged for human sign-off and users are responsible for verifying them.